Claude Tag Bundles act as holders for credentials to outside services. A company might put the key for its billing API in a Bundle, and Claude can then work with that billing service from Slack. The Claude Tag API opens this to automation: the organization's own systems call it to add credentials to a Bundle and to rotate the secrets inside them. This API is in beta and is offered to Claude Enterprise organizations only.